**Q: I saved a change to my hook and Claude Code's `/hooks` screen still has the old version. And once it does update, how can I see why the thing isn't firing?**

For the stale display, run `/hooks` again. If the old definition is still showing a few seconds after you save, rerunning the command refreshes the view.

For a hook that's listed but still doesn't fire, the matcher is the usual cause, so check it first. The next step is to watch hook evaluation as it happens. Start a session with debugging on:

```bash
claude --debug
```

Then trigger the tool call that the hook is supposed to respond to, and follow how Claude Code evaluates the hook.